**Worked example: one change, followed through Qlane**

Suppose a developer is modifying a web app and has added Qlane, a plugin from the Claude marketplace. The listing presents Qlane as AI QA (quality assurance) that runs an app in a browser on every pull request, and says that it lets a developer set up a test target, plan tests for a local diff and read what was found on a pull request. The steps below follow one change through those abilities.

**Step 1: prepare the repository.** The developer uses `setup-env`. This component finds the repository's Qlane project or creates it, and it creates or fixes a test target. It then has the developer go to a Qlane page and enter the target's variables and test credentials there.

**Step 2: check the work before opening a pull request.** The edits are still uncommitted, so the developer uses `test-local-changes`. The component asks Qlane for a plan of what should be tested for the current diff, that is, the local changes. It then drives the browser to exercise those cases against the running app.

**Step 3: read the findings.** Once a pull request is open and Qlane has results, the developer uses `bugs`. It displays the defects and the failing and blocked cases, along with reproduction steps and evidence, and afterwards locates the likely cause in the repository. The same component can also show findings from a recent test run rather than a pull request.